Rebuilding a full message out of individual stream events is work that the Anthropic TypeScript SDK already does. After `client.messages.stream()` starts a Claude API request, the finished reply can be obtained as one complete `Anthropic.Message`, even though it was delivered in pieces. The method that returns it is `finalMessage()`, and its result is awaited.

```typescript
const stream = client.messages.stream({
  model: "claude-opus-5-6",
  max_tokens: 64000,
  messages: [{ role: "user", content: "Summarize the rules of chess" }],
});

const message = await stream.finalMessage();
```